**Telemetry endpoint** is a setting on the **Config** page of the Claude for Government admin portal. It holds the base address of an agency's own OpenTelemetry collector, for example `https://otel-collector.example.gov:4318`, and it applies to all products. Each product appends its own paths to that address and sends OTLP over HTTP, not gRPC. The data travels directly from members' devices, so the collector has to be reachable from the networks those members use. By default the field is empty, and an empty endpoint turns telemetry off.